**Q: My code won't compile: `results, err := client.Messages.Batches.ResultsStreaming(ctx, id, query)`. The other batch calls in anthropic-sdk-go work with two variables. What's different?**

`ResultsStreaming` returns one value, so assigning it to two variables fails. In the Anthropic Go SDK, the method that reads a message batch's results has the return type `*jsonl.Stream[anthropic.MessageBatchIndividualResponse]`, with no `error` beside it. The other batch methods (`New`, `Get`, `List`, `Cancel` and `Delete`) return a result-and-error pair.

The method sends GET /v1/messages/batches/{message_batch_id}/results. Its arguments are a `context.Context`, the batch ID as a string, and an `anthropic.MessageBatchResultsParams`. Assign the result to a single variable:

```go
// query is an anthropic.MessageBatchResultsParams
stream := client.Messages.Batches.ResultsStreaming(ctx, messageBatchID, query)
// stream is a *jsonl.Stream[anthropic.MessageBatchIndividualResponse]
```